A sailing-regatta scoring service is switching from Amazon Bedrock (bedrock-runtime) to Claude Platform on AWS. Protest rulings go to Claude Opus 4.5 with a generous reasoning allowance, and routine results go to Claude Haiku 4.5 with a small one. The developer worries that one of the models loses this ability after the move.

Neither does. The allowance is extended thinking, sent in Messages API requests through the `thinking` field, for example:

```json
{"type": "enabled", "budget_tokens": 16000}
```

Claude Platform on AWS has the same support as Amazon Bedrock (bedrock-runtime). Claude Opus 4.5 and Claude Haiku 4.5 are available, while Claude Opus 4.6 and Claude Sonnet 4.6 are deprecated for this feature.

The budget must be at least 1,024 tokens and smaller than `max_tokens`. Extended thinking is a legacy feature overall, and Claude 4.7 and later models answer it with a 400 error.